**Merging saved instructions from several organizations**

An export that combines saved instructions from three Claude Enterprise organizations will show identical text three times for a person who is a member of all three. The repetition is expected, because those instructions are account-level settings. In the Claude Compliance API's beta user preferences endpoint (`GET /v1/compliance/organizations/{org_uuid}/user_preferences`, Claude Enterprise only), the account-level values are `conversation_preferences`, which holds **Instructions for Claude** from claude.ai, and `cowork_global_instructions`, which holds **Global instructions** from Cowork.